**Q: How does Axiom use Claude for drug toxicity prediction? Is it coding help, or does Claude touch the data too?**

Both, according to Axiom, which builds AI to predict drug toxicity. For coding, Axiom says it has used billions of tokens in Claude Code and uses it to write many of its PRs (pull requests). For the science, it says Claude agents with MCP (Model Context Protocol) servers have more recently become core tools. With the right MCP servers, Axiom says, the agents can directly query databases and storage services to interpret, transform and test correlations in data. They also help Axiom identify which data and features are most useful for predicting clinical drug toxicity. The account appears on Anthropic's Claude for Life Science Teams page.